Firmware for a smart thermostat is maintained partly by a coding agent, and its runs are long. The team fears that bringing in a more capable model will only add to the bill.

Timing decides that. Claude Platform's advisor tool (type `advisor_20260301`, beta header `advisor-tool-2026-03-01`) lets a lower-cost executor model consult a stronger advisor model that reads the conversation. On coding and agent tasks, it yields higher intelligence at similar cost on one condition: the advice has to reduce total tool calls and conversation length.

Two moments drive that improvement. The first is an early call, made once a few exploratory reads, such as the sensor driver files, are in the transcript. The second applies to difficult tasks and comes at the end, when file writes and test outputs are there for the advisor to see. The developer prompts the executor for both timings in its system prompt.